For a board-game café's table-reservation agent, the developer wants one test configuration that reaches tool servers on the office's private networks as well as a stub listening on a loopback address.

MCP tunnels on Claude Platform (research preview) handle this through the proxy's upstream allowlist in `config/mcp-proxy.yaml`:

```yaml
upstream:
  allowed_ips:
    - 10.0.0.0/8
    - 172.16.0.0/12
    - 192.168.0.0/16
    - 127.0.0.0/8       # loopback, for local testing only
```

The first three entries restate the RFC1918 private ranges that the proxy dials by default. They must appear because defining `allowed_ips` replaces the default set instead of adding to it. The fourth entry admits loopback and is meant for local testing only. The list exists for server-side request forgery (SSRF) protection, so `0.0.0.0/0`, which turns that protection off entirely, should be avoided outside local testing.